A data engineer, Rafael, is rewriting the parser for an existing pipeline that loads employees' Claude usage into a warehouse. The old parser assumed the reply was a bare list, and he needs the real outer shape.

The pipeline reads the Claude API's Get Per-User Token Usage endpoint, `GET /v1/organizations/analytics/user_usage_report`. This legacy report is for Claude Enterprise organizations and requires a `read:analytics` key. A 200 response is a JSON object with five top-level fields:

- `data`: the array of usage rows for this page.
- `data_refreshed_at`: the timestamp of the export that served the response. It is null, with empty `data`, when no export covers the range yet.
- `has_more`: whether another page exists.
- `next_page`: the cursor for that page, or null.
- `organization_id`: for example `org_013FP9SaFPBg7Kw7fetjn6cF`.

Rafael's parser should read rows from `data`. New integrations should use `GET /v1/organizations/analytics/usage` instead.